**Tools of the hcpcs_codes connector**

The `hcpcs_codes` MCP (Model Context Protocol) connector serves the `procedure-coding` skill in Anthropic's Claude for Healthcare plugin, which requires it for HCPCS Level II coding. The skill's README lists four tools for the connector:

```
search_codes
lookup_code
validate_code
list_codes
```

These names carry no prefix, unlike the tools of the optional CPT connector, `cpt_search_codes` and `cpt_lookup_code`.